# Questions and answers: time and cost in long-running Claude Code work

**Why did my cost estimate rise after an update?**
If your workspace is a data-residency workspace, Claude Code 2.1.239 (August 21, 2026) is a likely reason. That release added the 1.1× US-only-inference premium to the estimates behind `/cost`, the status line and `--max-budget-usd`. At that multiplier, usage estimated at $10.00 without the premium comes to $11.00.

**Does persistent retry mode wait out a spend limit?**
It stopped doing so in 2.1.239. Persistent retry mode, controlled by `CLAUDE_CODE_RETRY_WATCHDOG`, used to wait indefinitely for a reset after an organization spend-limit error or an out-of-credits error. The release made both errors fail immediately.

**How often does `/goal` check in on long-running background work?**
Repeat check-ins once came every 30 minutes. Version 2.1.239 spaced them out: 30 minutes, then 1 hour, then every 2 hours. A further limit arrived in 2.1.246 (August 25, 2026), when idle sessions were restricted to starting at most three check-ins per goal until your next message allowed three more.

**Does a goal survive resuming the session?**
Version 2.1.239 made the `claude --resume` picker restore the active goal of the session you choose.

**What happens to attached sessions when a self-hosted runner is told to stop?**
Claude Code 2.1.238 (August 20, 2026) added `claude self-hosted-runner --defer-shutdown-max-min <minutes>`. When a runner started with this flag receives SIGTERM, the termination signal, it goes on serving the sessions attached to it. Once the given number of minutes has passed, it parks whatever remains and exits.